**Can I check the migration log once Helm is done?**

*Rolling back self-hosted Claude Managed Agents on Kubernetes. I'd planned to let the server chart's `helm upgrade --wait` finish and read logs only if it failed.*

Read it while Helm is still waiting, since the log of a failed migration disappears. Use a different terminal from the one running Helm, with `$server` set to your server Deployment's name:

```bash
kubectl -n cma-server logs job/$server-migrate
```

Check the release number that follows `binary:`. You want the old release's number there. Seeing the new release's number means it's the wrong log, so run the command again. If you miss the log entirely, repeat the server chart's `helm upgrade` and read it during that attempt.